During code review, Mei notices that a teammate's admin tool treats one error string as the only way that registering the company's identity provider with Anthropic can fail. Anything else falls through as success.

The tool wraps the Claude API's Create Federation Issuer endpoint, `POST /v1/organizations/federation_issuers`, which adds a trusted OpenID Connect (OIDC) issuer for workload identity federation. It is true that `sandbox_egress_restricted` (HTTP 403, found at `error.details.error_code`) is the endpoint's one specific code. Like any other method, however, this one can also return the API's general HTTP errors. A `name` that is already used within the organization, for instance, returns 409.

Mei asks for two layers of handling: a check for the specific code, and a general path for any other error status. The tool authenticates with an `org:admin` OAuth access token, since Admin API keys are not accepted.